**Q: A teammate told me fallback credit is an Opus-only thing. We also run Sonnet. Which models does it actually cover?**

Your teammate's list is too short. Fallback credit is the Claude Platform beta feature (header `fallback-credit-2026-07-01`) that bills a retry of a refused request on another model at cache read prices when the retry sends the refusal's token. Ten models across four families are listed as supported:

- Fable: `claude-fable-5-2`, `claude-fable-5-1`, `claude-fable-5`
- Mythos: `claude-mythos-5-2`, `claude-mythos-5-1`
- Opus: `claude-opus-5-6`, `claude-opus-5-5`, `claude-opus-5`
- Sonnet: `claude-sonnet-5-6`, `claude-sonnet-5-5`

Compare your Sonnet version with that list: the two Sonnet entries are `claude-sonnet-5-6` and `claude-sonnet-5-5`.